LetMeWatch, the Claude marketplace plugin that extracts key frames from video using scene detection so Claude can analyze the footage, includes three slash commands. Slash commands are commands whose names begin with a forward slash. The plugin's listing shows them under its included items, alongside the letmewatch skill:

```
/video
/video-dir
/video-last
```